`request_id` on Claude Code's OpenTelemetry events is the server-assigned ID of an API request, such as `req_011...`, read from the `request-id` response header. When a response has no such header, as on Amazon Bedrock, Claude Code v2.1.282 or later takes the value from `x-amzn-requestid` instead. The attribute is present on `api_request`, `api_error`, `api_refusal`, `assistant_response`, `api_response_body`, `tool_result` and `tool_decision` events, provided the response carries one of the two headers.